**Q: My sister mentioned there's something for Claude that helps you make your own board game. I'd love to do one about our family for the holidays. What is it, and do I end up with something I can actually play?**

She most likely means Board Game Design, a plugin listed in the Claude marketplace at claude.com/marketplace/plugins/board-game-design. It is for making a board or card game about your family, your friends or an idea of yours, so a family game is one of the uses it names. According to its listing, the plugin produces the rules, the board and the cards, tested in 2,000 simulated games and ready to print. The testing figure and the print-ready result are the listing's own claims. The page has an "Add to Claude" link.